Message reads in Anthropic's Safety Cases API (beta) are tied to the organization's Safety Cases: a message is readable only if one of those cases lists it. On Claude Platform, this restriction is placed on access tokens. On Claude Platform on AWS and on Claude Models on Google Cloud (Anthropic managed), it governs every read.